Cowork sessions in the cloud aren't indexed for search in a Claude Enterprise organization that uses a customer-managed encryption key (CMEK). As a result, search matches only their titles. Cloud runs of scheduled tasks fall in the same category, so they too can be found by title but not by the content inside the run.